**`use_bedrock` and `use_vertex` in the Claude Code base action**

`use_bedrock` and `use_vertex` are settings of the Claude Code base action (the `base-action` directory of anthropics/claude-code-action) that select a provider other than the default Anthropic API. With the first, the action uses AWS Bedrock and authenticates through OIDC (OpenID Connect):

```yaml
use_bedrock: true
```

With the second, it uses Google Vertex AI, also with OIDC authentication:

```yaml
use_vertex: true
```